**Why Sentry × Claude Managed Agents left claude-cookbooks**

Sentry × Claude Managed Agents is a runnable app rather than a notebook, and that is the reason it was moved out of anthropics/claude-cookbooks. Runnable apps belong in anthropics/claude-quickstarts, so the example now lives there. The claude-cookbooks repository still keeps its notebook demos for Claude Managed Agents, Anthropic's hosted runtime for stateful, tool-using agents. One of those is `sre_incident_responder.ipynb`, in which a pager alert starts a session and the agent investigates and opens a PR.